**`deployedApi()` in the Chat SDK × Managed Agents quickstart**

`deployedApi()` is what a deployed host mounts once the quickstart leaves its local Node server. If configuration is missing, it responds with a 500 that names the absent variable, instead of failing deep inside the Anthropic SDK on the first call. Three values have to be set on the platform as env vars or secrets:

```
ANTHROPIC_API_KEY
CLAUDE_AGENT_ID
CLAUDE_ENVIRONMENT_ID
```

A deployment cannot lean on `ant auth login`, because those CLI credentials exist only on the developer's machine.